An Owner is needed twice when a Claude Enterprise MCP tunnel changes from one self-supplied certificate authority (CA) to another. The first time is to add the new CA, after you have noted the old fingerprint and created the replacement. You then issue a server certificate from it, verify the result, restart or reload the proxy, store the new `ca.key` in your secrets manager, and run a tool-call test. The second time is to revoke the old CA, only after that test passes. The procedure is named **Replace your own CA**.